`gitlab.com` comes preset under **Allowed websites** in Claude Tag's **Connect GitLab** form, which covers GitLab SaaS. The form adds the GitLab connector, through which Claude calls the GitLab API with a personal access token, and **Allowed websites** is found on its **Advanced** tab. A self-managed instance has no such preset, so the admin adds its hostname there by hand. Self-managed instances are supported when they are reachable from the public internet.